**Q: Okay, possibly a silly question, but I've been wondering. After Claude answers a request where I slipped a new system instruction in between turns, does that instruction sit on a server somewhere, like a saved setting?**

It doesn't. Once the response is returned, nothing from a mid-conversation system message is stored server-side. The feature is a request-shape capability of the Messages API, meaning that it concerns how you arrange the request: you append a `{"role": "system"}` message to `messages` on `/v1/messages`, at the point where the instruction becomes relevant. That message then flows through the standard inference path. The feature is eligible for zero data retention (ZDR), though restrictions apply to Covered Models.